To monitor its encryption key, a brewery's ordering-assistant team plans an alarm that fires whenever key usage falls below the number of Claude requests. The alarm would rest on a wrong assumption.

In a workspace using Enterprise Frontier Safeguards (EFS, in beta) on Claude Platform on AWS, a customer-managed key is your own AWS KMS key, registered with Anthropic. Once the key takes effect, AWS CloudTrail shows `Encrypt` or `Decrypt` calls on it, but not one for each request, so the two counts aren't expected to match.

The caller is the thing to check. Every call from outside your team should show `userIdentity.invokedBy` with the value `aws-external-anthropic.amazonaws.com`. This is the AWS service principal that your key policy allows. Should a call come from anyone else, contact your Anthropic account team.